**`metadata` body parameter (Update a Memory Store, Claude API beta)**

`metadata` is an optional map, or null, in the body of the Claude API's beta Update a Memory Store endpoint (`POST /v1/memory_stores/{memory_store_id}`). It lists changes to apply to the store's metadata and does not replace the whole set. A key set to a string is added or replaced, a key set to `null` is removed, and any key left out keeps its value. This body sets `team`, removes `stage` and leaves every other key alone:

```json
{"metadata": {"team": "search", "stage": null}}
```